`ant apply`, a command of the `ant` CLI, creates two persistent resources from files in the CopilotKit finance assistant quickstart of anthropics/claude-quickstarts. The first is the agent, defined in `agents/financial-assistant.md`; that file's frontmatter is the configuration and its prose is the system prompt. The second is the agent's container, defined in `environments/financial-assistant.yaml`.